**How a remotely delivered Claude Code policy can be sidestepped**

Suppose a repository's settings supply an API key belonging to a Console organization, and a developer runs Claude Code with it. That developer can end up without the policy the organization delivers remotely. A second route involves the policy's local cache, since changes a developer makes there can take effect when Claude Code starts. Both gaps concern server-managed settings, which `/status` labels `(remote)` on its `Setting sources` line.